Adaptive thinking is a setting, supported by Claude's latest models as of Anthropic's May 13, 2026 computer use best practices article (which covers the Claude 4.6 family and Claude Opus 4.7), that lets Claude determine when and how much to use extended thinking. The decision depends on each request's complexity and replaces a manually set thinking token budget. In computer use, Anthropic says this lets Claude think through what it sees on screen, plan multi-step interactions, and self-correct before it commits to a click or keystroke.